**No MDM here, mostly Linux hosts and images we bake ourselves. Which Claude Code policy method suits us, and do edits wait for a restart?**

Use file-based managed settings: a `managed-settings.json` placed in a system directory on each machine. This mechanism is the fit for machines without MDM, Linux hosts, and images you build yourself. On Linux the path is `/etc/claude-code/managed-settings.json`.

Edits don't have to wait for the next launch. Claude Code reads the file at startup and reloads it when a file changes. That differs from MDM or OS-level policy, which is checked for changes every 30 minutes, and from server-managed settings, which are polled hourly.